**Q: I'm in-house and running on defaults. I shouldn't have to pick a "matter" before using the employment-legal handbook skill, right?**

Right. The `handbook-updates` skill in Anthropic's employment-legal plugin checks `## Matter workspaces` in the practice-level CLAUDE.md. A matter workspace gives each matter its own folder and context. For in-house users the default value of `Enabled` is `✗`, and in that case the skill uses practice-level context and the matter machinery is invisible. If workspaces are enabled and no matter is active, the skill tells Claude to ask which matter the work is for. The user then either says `practice-level` or runs:

```
/employment-legal:matter-workspace switch <slug>
```